**The Compliance API Activity Feed indexes within about a minute, so back-to-back hourly `created_at` windows should capture every Access Transparency event. Anything wrong with that?**

Yes, that design can drop events. The usual 1-minute indexing lag does not apply to the two Access Transparency types, `anthropic_access` (human views by Anthropic personnel) and `cmek_preserve` (content preservation). Either can become visible up to 2 business days after its `created_at`.

Picture an event recorded at 10:20 on Monday that is indexed on Tuesday. Your 10:00 to 11:00 window was queried long before, and no later window includes that timestamp. When you poll with `created_at.gte` and `created_at.lt`, overlap consecutive windows by at least 2 business days for these event types so that a late-indexed event is still picked up.